**Q: Our firm hasn't hooked up a custodian yet. I assume the estate brief can still pick up titling and beneficiaries from somewhere else?**

That's right. The estate-and-tax-brief skill in Anthropic's Claude for Financial Advisors plugin covers two cases: no custodian connector is live, or the custodian doesn't report an account's beneficiaries. In either one, Claude is told to take that account's titling and beneficiaries from the portfolio platform, the alts (alternative investment) platform, the estate platform's balance sheet, or the advisor.

Attribution is the condition. Each value is credited to whichever of these returned it, and a value standing in for the custodian is reported as that platform's own, never as the custodian's record.